A member who signs in to Claude for Word, Excel, PowerPoint, or Outlook using an account in their Claude organization can find that Claude declines to read some content with Microsoft Purview labels. That happens when the organization is on an Enterprise plan and has chosen labels to block. The Enterprise plan is where the capability is offered, and the organization sign-in is what makes it apply to the member. Its name is sensitivity label blocking.